`code_execution_20260120` being accepted by a model is no proof that the model supports programmatic tool calling, the Claude API feature that lets Claude call your tools from code in a code execution container. Claude Haiku 4.5 shows the gap: it accepts that tool version and later ones, yet it does not support the feature. In the Haiku family, claude-haiku-5-5 is on the list of supported models.